**Supplying the web search auth header from a script**

Claude Desktop on 3P obtains the auth header for its bundled web search connector by running a script ahead of each request and reading a JSON object from the script's stdout. The result is cached, so the same headers are reused until the `headersHelperTtlSec` TTL runs out. The script is configured in the `headersHelper` field of the `managedMcpServers` entry that has `server` set to `websearch`. For Exa, its stdout would be:

```json
{ "x-api-key": "<api key>" }
```